# Default model and effort for Claude Code subagents

When Claude Code hands part of a job to a subagent, an agent team teammate or a workflow agent, environment variables can supply defaults for that agent's model and effort level.

`CLAUDE_CODE_SUBAGENT_MODEL` names the default model for subagents, teammates and workflow agents that haven't been assigned one another way. Its value is either an alias such as `haiku` or a full model name. The value `inherit` has the same effect as leaving the variable unset.

Because it is a default, the variable yields to two more specific sources. One is a model that Claude passes at the moment it spawns the agent. The other is a `model` field in the agent's definition, and this field wins even when it says `inherit`. The order was different before v2.1.251, when the variable overrode both the per-invocation model and the definition's field.

Anyone who wants a single model everywhere sets `CLAUDE_CODE_SUBAGENT_MODEL_FORCE` to `1`. It changes that precedence and forces one model onto subagents, teammates and workflow agents. It needs Claude Code v2.1.257 or later.

Effort has a narrower default. `CLAUDE_CODE_SUBAGENT_EFFORT` accepts `low`, `medium`, `high`, `xhigh` or `max` and sets the default effort level for subagents and workflow agents. Forks, forked skills and teammates are outside its reach, so a teammate can pick up the model default but not the effort default. The effort variable requires v2.1.315 or later.

```bash
export CLAUDE_CODE_SUBAGENT_MODEL="haiku"
export CLAUDE_CODE_SUBAGENT_EFFORT="medium"
claude
```